A failed upgrade left a podcast network's agent server down, and nobody could check which show-notes agents were frozen before the database was restored. The restored server now shows three frozen agents, and the admin is tempted to trust that number.

On self-hosted Claude Managed Agents, a list read after the restore lacks pauses that came after the backup. With workers and applications still stopped, the administrator reads `GET /v1/agents?include_archived=true` and notes each agent whose `status.type` is `pausing` or `paused`. Then she pauses every agent, including archived ones. Later, she unpauses an agent that she didn't note only if she's sure that it wasn't paused before the restore.

Had she managed to read the list before the restore, the job would be narrower: pause each agent noted then, again as an administrator and with workers and applications stopped.